**Is it true that the IM Chat part of Zoom's Team Chat API is only a single endpoint?**

Yes. The IM Chat tag of the Zoom Team Chat API contains one operation, which sends IM messages:

```
POST https://api.zoom.us/v2/im/users/me/chat/messages
```

Its operation ID is `sendimmessages`, written entirely in lowercase. The path starts with `/im` and uses the literal segment `me`. It is a separate entry from POST `/chat/users/{userId}/messages` (`sendaChatMessage`), which belongs to the Chat Messages tag. The Zoom plugin's `team-chat.md` reference in anthropics/knowledge-work-plugins lists it and notes that scopes are defined per operation on the Zoom API Hub.